**`model` in Claude Code skill frontmatter**

The `model` field in a Claude Code skill's `SKILL.md` sets the model for the turn in which you run the skill with `/name`. It accepts the values of the `/model` command, or `inherit` for the active model. When Claude runs the skill itself, the session keeps its model. The same can happen in plan mode, in auto mode, or under model restrictions. If the skill also has `context: fork`, which runs it in a forked subagent, the value is that subagent's per-invocation model.

```yaml
---
name: my-skill
model: inherit
---
```